Outside counsel for a packaging company wants to argue that an asserted patent merely joins two earlier designs. He has both earlier documents and asks whether placing them side by side in a chart is enough.

Under the `/claim-chart` skill in the litigation-legal plugin of Anthropic's claude-for-legal repository, it is not. For obviousness under §103, Step 6 of the patent workflow requires three things: a primary reference, one or more secondary references, and a documented motivation to combine them under *KSR* (*KSR Int'l Co. v. Teleflex Inc.*, 550 U.S. 398 (2007)). The skill also tells Claude to flag explicit teaching, suggestion or motivation; market or design-need motivation; reasonable expectation of success; and secondary considerations, such as commercial success or copying. The step applies in invalidity mode only, which he would select this way:

```
/claim-chart --patent --invalidity
```